**Self-test: four true-or-false statements on Claude API prompt caching**

These statements concern requests made with `client.messages.create` in the TypeScript SDK (`@anthropic-ai/sdk`). The prefix is the opening portion of a request that repeated calls have in common.

**1. "Fixing one typo in a long system prompt leaves the rest of the cached content usable."** False. Caching works as a prefix match, so changing any byte invalidates all content that comes after it. How small the edit is makes no difference.

**2. "Sending the same tools in a different order is harmless."** False, for the same reason: the bytes differ. Cache-friendly design keeps the tool order deterministic, freezes the system prompt, and decides on purpose where volatile content, such as per-request values, will sit.

**3. "An entry created with `cache_control: { type: "ephemeral" }` has a time-to-live of one hour."** False. The default time-to-live (TTL) is 5 minutes. One hour has to be requested explicitly on the content block, as `cache_control: { type: "ephemeral", ttl: "1h" }`. A longer TTL does not relax the matching rule from statement 1.

**4. "Marking individual blocks is an option for special needs, not the starting point."** True. Adding `cache_control` to particular content blocks is called manual cache control, and it is the choice when an application needs fine-grained control over what is cached. Otherwise the recommended approach is automatic caching, with `cache_control` at the top level of the request. A manually marked block, used as an element of the `system` array, looks like this:

```typescript
{
  type: "text",
  text: "You are an expert on this large document...",
  cache_control: { type: "ephemeral" },
}
```